**Coming from Claude Sonnet 5.5, is it fine to leave effort unset on Claude Opus 5.6? And should I touch my client's waiting logic?**

Set the effort level explicitly. That step applies to Messages API code moving to Claude Opus 5.6 from Claude Opus 5, 4.8, 4.7, 4.6, 4.5, Claude Sonnet 5.5, or Claude Sonnet 5. A given level doesn't mean the same amount of thinking on every model, so begin at `medium` and compare results on your tasks.

As for waiting, show progress and avoid timeouts if you stream summaries, use LiteLLM, or have a client that waits for text. This second step covers the same seven starting models plus Claude Opus 5.5 and Claude Opus 4.1.